`ListResourcesRequest` is the message an MCP client sends to request the list of resources a server has, as defined in the Model Context Protocol 2026-07-28 schema. It is a JSON-RPC request with four fields: `jsonrpc` fixed at `"2.0"`, an `id` of type `RequestId`, a `method` fixed at `"resources/list"`, and `params` of type `PaginatedRequestParams`.

```typescript
interface ListResourcesRequest {
  jsonrpc: "2.0";
  id: RequestId;
  params: PaginatedRequestParams;
  method: "resources/list";
}
```